**Why a new Claude smart report may not offer a team to pick**

When an organization has no RBAC groups (groups that use role-based permissions) and no department or cost center fields arriving in its SCIM user payload, the person creating a report has no way to choose a specific team. Meeting either requirement is enough: a single RBAC group, or SCIM provisioning from the identity provider that carries department or cost center. With one of those in place, the option to select a team or department becomes available when creating a smart report on a Claude Enterprise plan.